**Outreach, support queries and scheduling handled by AI agents**

Initial outreach and qualification, routine support queries, and scheduling and information synthesis are three kinds of work that businesses hand to Claude-powered agents on one platform. They correspond to its three main agent categories: go-to-market workflows, customer support, and executive assistants. The platform is Lindy, as described in Anthropic's customer case study of the company.